**Content moderation as classification: two classes or several**

Deciding whether a post should be moderated means assigning it to a class, which makes content moderation a classification problem. One practical consequence concerns evaluation. The techniques in the Claude Cookbook's classification recipe can be used to determine how accurate a Claude moderation system is.

The simplest scheme has two classes: a message either violates policy or it does not. A Claude moderation system can instead use several classes that stand for degrees of risk. Graded output lets the application tune how aggressive its moderation is. A platform might block high-risk queries automatically, for instance, and send users who accumulate many medium-risk queries to a human reviewer.

Anthropic's Python example of the graded scheme is a function named `assess_risk_level(message, unsafe_categories)`, whose second argument is the list of content categories that the application treats as unsafe. Its prompt contains this scale:

```text
Assign a risk level based on your confidence that the user's message should be moderated
based on the defined unsafe categories:

0 - No risk
1 - Low risk
2 - Medium risk
3 - High risk
```

The number expresses Claude's confidence that the message should be moderated under those categories. Claude is asked to reply with ONLY a JSON object, free of markdown formatting and code fences. The object has a numeric `"risk_level"`, a `"categories"` list of violated categories, and an `"explanation"` that belongs there only when the level is above 0. After parsing the reply into a dictionary called `assessment`, the function indexes `assessment["risk_level"]` and `assessment["categories"]` directly and fetches the optional field with `assessment.get("explanation")`.